**`Shift+Left` and `Ctrl+]` in fullscreen mode**

`Shift+Left` and `Ctrl+]` are two keys that Claude Code 2.1.348 (December 15, 2026) added to fullscreen mode. Pressed at an empty prompt, `Shift+Left` showed a cursor from which text could be selected. With that cursor resting on a link, `Ctrl+]` opened the link. The empty-prompt condition is part of how `Shift+Left` was described for this purpose.